**Our logs show Windows laptops calling DigiCert on port 80 even when Claude Desktop is closed. Is that expected?**

Yes. Windows checks with DigiCert whether the certificates that signed Claude Desktop have been revoked. It does so, for instance, during installation of the `.msix` package. The app's Windows service also has Windows run the check, which explains the requests that you see while the app isn't open.

For devices running Claude Desktop on third-party (3P), allow these hosts over HTTP on port 80 where you can:

* `ocsp.digicert.com`
* `crl3.digicert.com`
* `crl4.digicert.com`

If you block them, the app installs and runs without the revocation check, and shell commands in tasks can be slower to start.